An assistant that runs shell commands with the Bash tool may also need Claude to open and change files. Putting several Claude tools in one request is supported, as long as the developer counts the extra tokens of every tool included and picks a tool version that matches the Claude model in use. Under those two conditions, the file work can be handled by the text editor tool.